A wedding venue's agent draws on one set of vendor notes all year. During quote preparation it should read the florist pricing first, while during day-of coordination it should look only at contact and arrival details. The developer has been rewriting the notes' general summary before each run.

In Claude Managed Agents, those notes are a memory store (public beta), a persistent collection of text documents. The `memory_store` session resource has an optional `instructions` field for guidance that applies to that store in one session. It adds to the store's own `name` and `description`, which can stay unchanged, and it is limited to 4,096 characters. In Python:

```python
session = client.beta.sessions.create(
    agent=agent.id,
    environment_id=environment.id,
    resources=[
        {
            "type": "memory_store",
            "memory_store_id": store.id,
            "instructions": "Day-of run: use vendor contacts and arrival times only.",
        }
    ],
)
```